**Viewing Claude Code context usage file by file**

A breakdown by category tells you which kinds of content occupy Claude Code's context window, but sometimes the question is about individual files. If you are working in fullscreen mode and want the list on a per-file basis, append the word `all` to the `/context` command, which on its own reports live usage by category. The full command is:

```
/context all
```